`read:org_audit` needs no companion scope to reveal who made a Security posture attestation. Security posture is part of what the Compliance API reads for a Claude Enterprise organization, and an Enterprise Admin API key holding the audit scope alone can read the person behind an attestation. One condition applies: the key sees that detail only where the endpoint returns it for the organization.